**`cacheScope` in MCP's `ListPromptsResult`**

`cacheScope` is a required field of `ListPromptsResult`, the result that a server returns for `prompts/list` in the Model Context Protocol (MCP) specification, version 2026-07-28. It indicates the intended scope of the cached response and accepts two values, `"public"` and `"private"`. The distinction is analogous to HTTP's `Cache-Control: public` versus `Cache-Control: private`.

```ts
cacheScope: "public" | "private";
```